# Worked example: who moves when a Claude for Government sign-in rule changes

A Claude for Government tenant has two organizations, Research and Operations. Its tenant administrator replaces the sign-in rule that sent `example.gov` addresses to Research with one that sends them to Operations, and removes the only rule that covered a second verified domain. Sign-in rules run at every sign-in, so existing Research members are affected in different ways.

- **Ana** has an `example.gov` address and an account that the directory doesn't manage. She now matches a rule pointing to a different organization and moves to Operations at her next sign-in.
- **Ben** has an `example.gov` account that was linked through SCIM directory provisioning. Sign-in rules do not move him, because only provisioning rules move directory-managed accounts.
- **Carla** is the only active Primary Owner of Research. She stays. A Primary Owner is moved only when they are also a tenant administrator and the organization has another active Primary Owner.
- **Dev** is on the second domain and now matches no rule. He keeps Research and can still sign in, since the refusal for matching no rule applies only to people who have no account yet.

## What the move does to Ana

Ana's active sessions end. She loses her seat and role in Research and joins Operations as a User, or in the role that the group mappings of Operations give her. She is reseated according to the seats Operations has available. Her account itself is kept, and any admin API keys she created are not revoked by the move. Her chat history in the Claude desktop app is unaffected, because the app stores conversations on her own device.